**Is Anthropic doing a talk on how the Claude Code team reviews its own code? When is it, and who's presenting?**

Yes. Anthropic scheduled a webinar titled "How the Claude Code team does code review" for November 18, 2026, from 12:00 to 1:00 PM PT. The featured speaker is Morgan Westlee Lunt, a PM on Claude Code at Anthropic. The announcement named three things the hour would cover: each layer of the review process, the places where humans stay in the loop, and how attendees can adopt these practices on their own teams.